One morning's run of a catering company's quote collector fails five times with five different sentences, and the developer wonders whether five things broke. Each request asked for a file that a tool generated during a Claude chat.

All five are the same 404 `not_found_error` from the Claude Compliance API's generated-file endpoints. The metadata endpoint says `Generated file not found`. The content endpoint says `Generated file content not found` or `File content not found`. Either endpoint can also say `File not found` or `Chat conversation not found`. Which wording appears depends on the endpoint, the form of the ID and what is missing.

The remedy does not vary: use Get chat messages to look up the chat that the ID came from. The collector should match on status code and `error.type`, because messages might be reworded over time.